**Q: Does Dx Reporting connect to anything outside Claude?**

Yes. The Dx Reporting plugin, listed in the Claude marketplace for DevExpress XtraReports development, includes a connector called Dxdocs, and that connector connects to `api.devexpress.com`. It is the one connector shown under the listing's "What's included" heading. The remaining contents of the plugin are six skills for building and integrating DevExpress reports on .NET platforms such as ASP.NET Core, Blazor, WinForms and WPF, and one agent, DevExpress Report Designer Expert.